**Reading a Bedrock agent's memory tool settings with Terraform**

To see how memory tools are configured for a Managed Agents agent running on Amazon Bedrock, a Terraform user can read two values. One is a list of tool entries, held in the Attributes List `configs`. The other is a single Attributes object named `default_config`. Neither can be set through the data source, since each is read-only. Both sit under `tools.memory_toolset_20261030` in the `anthropic_beta_bedrock_agent` data source, part of the public beta Anthropic Terraform provider published as `anthropics/anthropic`.

```text
tools
  memory_toolset_20261030
    configs
    default_config
```